**About to author my first Agent Skill for Claude. What mental model should I use for laying it out?**

Picture the onboarding guide you would put together for a new team member, and organize the Skill that way. An Agent Skill is a directory inside the virtual machine where Claude operates with filesystem access. It can hold instructions, executable code, and reference materials.

A PDF Skill, for example, might be a `pdf-processing/` directory with `SKILL.md` for the main instructions, `FORMS.md` as a form-filling guide, `REFERENCE.md` as a detailed API reference, and `scripts/fill_form.py` as a utility script. Because Claude can read those files and run that code in its VM environment, a Skill provides capabilities that prompts alone can't.